A Managed Agents session is what you create to start running tasks with an agent in Claude Managed Agents, a beta feature. It is a stateful resource, and its transcript persists until you delete it. This detail accompanies the feature's zero data retention (ZDR) status: Claude Managed Agents is not eligible for ZDR, except for self-hosted Managed Agents under Legacy ZDR.